An accountant running workshops on spreadsheets asks her web developer for a button that shows attendees what is on her monitor, and a second button that ends the display. The workshop site uses the Zoom Video SDK for Web, where screen sharing from the sender's side takes two calls on the media stream.

```javascript
// Start sharing
await stream.startShareScreen(canvas);

// Stop sharing
await stream.stopShareScreen();
```

The developer connects the first button to `startShareScreen`, which takes a `canvas` argument, and the second to `stopShareScreen`, which is called without arguments. Both are awaited, as the Zoom plugin's guide says all SDK operations are async. The `stream` comes from `client.getMediaStream()`, called only after `client.join()` completes. Viewing someone else's share is handled separately, through the `active-share-change` event.